# Troubleshooting: a Claude Code marketplace added by `marketplace.json` URL

This entry covers plugin marketplaces whose catalog is served as a file from a web server and added like this:

```
/plugin marketplace add https://plugins.example.com/marketplace.json
```

A user needs HTTPS access to the URL. A missing `git` doesn't explain a failed add, because the catalog itself is fetched without it.

**The catalog download fails.** Compare your file and server with the limits that Claude Code applies to a `url` marketplace source. The file may be 5 MiB at most, and the server must respond within 10 seconds. Then inspect any redirects: one that leads to a different origin has to use `https://` and must not target a loopback, link-local or cloud-metadata host. Going from `https://` to `http://` therefore fails.

**The final server doesn't receive your headers.** Headers configured on the marketplace source or on a plugin entry aren't forwarded across origins. Once a redirect sends the request to a different origin, it arrives with none of them.

**The add works, but an install fails.** The message reads:

```
its marketplace entry path does not stay inside the marketplace directory
```

Look in the catalog's `plugins` array for an entry whose `source` is a relative path such as `./plugins/formatter`. With a bare URL, Claude Code downloads the single catalog file and nothing beside it, so the plugin's folder never arrives. You can fix this in two ways:

- Give each entry a source that Claude Code can fetch independently, for example a `github` repository or an `archive` URL.
- Move the marketplace into a git repository, so that Claude Code clones the entire tree.